Up to 2 business days can separate a human view of your content at Anthropic, or a preservation of it, from the arrival of the matching record in your Compliance API feed. A monitor that expects an instant signal rests on a wrong assumption, as this feed is not a real-time alerting channel. The delivery window covers both activity types that Access Transparency writes on Claude Platform, `anthropic_access` for access and `cmek_preserve` for preservation.